**`group_by=["model", "cost_type", "token_type"]` and the rows it yields (Python)**

This grouping on the cost endpoint of Claude Platform's beta Usage and Cost Analytics API produces eight rows for each model. Five have the cost type `tokens`, one for every token type (`cache_read_input_tokens` is an example). The other three are `web_search`, `code_execution`, and `session_usage`. The Python SDK call for September 2026:

```python
client = anthropic.Anthropic()

rows = client.beta.organization.analytics.cost.list(
    starting_at="2026-09-01T00:00:00Z",
    ending_at="2026-10-01T00:00:00Z",
    group_by=["model", "cost_type", "token_type"],
)

for row in rows:
    print(
        f"{row.group.model} {row.group.cost_type} {row.group.token_type}: {row.cost.amount}"
    )
```

`row.cost.amount` is a decimal string in cents.